**Pre-merge checklist: is your preserved thinking test capable of going red?**

On the Claude API, a thinking block fails the prefix check when content before it has changed since Claude produced it. Work through these items before trusting a test meant to catch that.

- [ ] **The traffic goes through your own code.** The session targets a model with preserved thinking, such as `claude-opus-5-6`.
- [ ] **Every request carries the same two things.** They are the beta header `thinking-binding-controls-2026-08-01` and this setting:

```json
{
  "thinking": {
    "type": "adaptive",
    "block_binding": {"prefix_mismatch_behavior": "drop_block"}
  }
}
```

- [ ] **The prompts are hard enough.** With adaptive thinking, `claude-opus-5-6` may answer a simple question without thinking, so the test asserts that response one holds a `thinking` block.
- [ ] **One change is planted.** Adding a `system` prompt to the third request alone works.
- [ ] **The planted change is reported.** The response's `input_transformations` array should name the thinking blocks positioned after the change. If it names none, confirm that the history contains a thinking block.
- [ ] **The failure condition is narrow.** Only an entry with reason `prefix_binding_mismatch` fails the test.

The last item matters for sessions that switch models. A test demanding an empty array breaks there, since `model_binding_mismatch` or `organization_binding_mismatch` entries are expected. The first reason means the new model can't read blocks from the model that produced them, and the right response is to go on sending the full conversation. The second means the API dropped a block that came from another account. Neither calls for a code fix.

After seeing the test fail, remove the planted change and run real sessions with the header and `"error"`.